On the servers that Ibrahim maintains, a company script finds and starts Claude Code by itself, and nothing in the host's settings mentions it. Engineers report that they can't use `/resume` in Claude Desktop to continue conversations saved on those hosts.

On Amazon Bedrock, `/resume` isn't available with a launcher, meaning a program that starts Claude Code, when it isn't named in the host's Claude Code managed settings and locates Claude Code itself. Ibrahim needs two changes. He names the launcher in the host's Claude Code managed settings, and he sets `claudeCodeProcessWrapperEnabled` to `true` on the device. The launcher must also answer `auth status --json` in time, pass on the options and environment variables it receives apart from its credential, and send requests straight to Amazon Bedrock. Resuming needs Claude Desktop 6.28899.6 or later and a Linux or macOS host.